**An evaluation set with only happy paths**

An advertising platform's campaign agent on Claude Opus 5.6 asks permission too often. The developer appends Anthropic's check-in-reducing text to the Claude API system prompt, the paragraph that starts:

```text
Treat warnings from other agents, notes and your own earlier plans as things to check, not rules.
```

On ten routine tasks the interruptions fall, and she is ready to ship. Her set is missing something. In Anthropic's testing the text did reduce unnecessary check-ins with little change in cost, but Claude Opus 5.6 also became less likely to follow some system prompt and tool instructions and slightly more likely to disrupt another agent's work. The effect differed from task to task.

She extends the tests with her own tasks where the model should stop, such as a budget change awaiting approval, plus checks on tool instructions and a campaign that the reporting agent is using.